**Writing student text in the `k12-lesson-plan-creation` skill**

The `k12-lesson-plan-creation` skill, published in the GitHub repository anthropics/k12-teacher-skills, builds classroom-ready lesson plans. Its output contract, the file `references/output.md`, sets hard requirements for the content of every document in a lesson package, and several of them govern the words that students read.

Grade and reading level are treated as two separate things. Student-facing text is written at the students' reading level, and a teacher may state that level apart from the grade. When a teacher says "my 6th graders read at a 2nd–4th grade level," the content stays at grade 6, while the sentences become ones a 2nd–4th grade reader can handle: short, built from everyday words, and giving one instruction at a time.

Language is handled with similar care. The documents use the phrase "home language" instead of naming a particular language, and a translation is printed only into a language that the teacher has named.

Sentence supports are the contract's tool for getting a student writing. A support is plain text located where the student writes, and it takes one of two forms: a starter to begin from, such as "One central idea is…", or a fill-in frame whose blanks are sized for the student's handwriting. Its job is to help the student start, not answer, so it never pre-fills what the task is asking for.

Placement is deliberate. Each support goes on the specific task whose writing move is hardest, and that includes the explain-why beside a math equation. A single bank copied across problems is ruled out. For K-2 students and multilingual learners, every task that calls for composed sentences carries a support. Tasks answered with only a number, a single word or a drawing need none.